**Building a first Claude Code plugin by asking questions**

A first-time plugin author begins by asking about directory structure, and the plugin-structure skill guides the plan. When the plugin needs a Model Context Protocol (MCP) server, a question like "How do I add an MCP server for database access?" brings in the mcp-integration skill. When it needs hooks, a request like "Create a PreToolUse hook that validates file writes" brings in hook-development. The last two steps apply only if needed. This three-step sequence is the Quick Start of Anthropic's plugin-dev toolkit for Claude Code.